**Labeling a tool that writes files into a user's folder**

Nadia is finishing a tool for her school's coursework connector that lets teachers have Claude drop a worksheet into a class folder. She copied the tool definition from a search tool, so it still claims to be read-only and has no display name.

A tool that saves a file received through the experimental MCP extension `io.modelcontextprotocol/files` should describe itself differently. In its `annotations`, it needs a `title`, `readOnlyHint: false`, and `destructiveHint: true`:

```json
{
  "name": "save_to_folder",
  "description": "Save a file to a folder",
  "annotations": { "title": "Save to folder", "readOnlyHint": false, "destructiveHint": true }
}
```

The example leaves out `inputSchema`, which holds the file argument, the top-level argument marked with `x-mcp-file` that takes the teacher's file. Nadia should expect breaking changes to the extension. Claude transfers files only when the connector is added from the Connectors Directory and the server serves MCP revision 2026-07-28.